# Troubleshooting: Claude Console sign-in in Claude Desktop on 3P

This entry covers Claude Desktop on 3P (third-party inference) with the Claude API as provider, where users authenticate through **Sign in with Claude Console**.

**Sign-in doesn't complete on a restricted network.**
Confirm that the device can reach all five required hosts:

* `api.anthropic.com`
* `platform.claude.com`
* `hcaptcha.com`
* `*.hcaptcha.com`
* `challenges.cloudflare.com`

People who use single sign-on for Claude Console need three more: `api.workos.com`, `auth.workos.com`, and `sso.claude.com`.

**Usage is billed to an unexpected organization.**
During sign-in the app opens the browser, where the user selects a Claude Console (API) organization. Billing follows that selection, so find out which organization the user picked.

**The app asks a user to sign in again after several weeks.**
That is expected. Claude Desktop stores the sign-in encrypted on the device and renews it when needed, without creating an API key, but it prompts for a fresh sign-in about a month after the last one.

**Personal API keys appear in the Console organization.**
Versions before 3.1623.0 created a personal API key whenever a user signed in with Claude Console, and the app never deletes those keys. Updating to 3.1623.0 or later doesn't retire one either. The updated device goes on using its key until one of these happens:

1. You revoke the key in Claude Console.
2. The user signs out.
3. You set `enforceConsoleSignInOrgList` to `true`.

The next sign-in on that device creates no key.